**Overheard at the whiteboard: improving a merchant assistant that already ships**

Priya runs a marketplace team with a working assistant for its sellers. Tom had just tried the Claude Code plugin from Claude for commerce, the open-source reference blueprint for shopping and merchant agents on Claude.

**Priya:** We aren't starting fresh. Is there anything in it for an agent that's already live?

**Tom:** The plugin has four commands and six skills, and two of the commands target an existing agent. `/review-commerce-agent` maps ours, compares it with the reference, and converts whichever parts we choose. `/add-commerce-flow` extends an agent by one flow.

**Priya:** Compares it with what, exactly?

**Tom:** With the repository. You clone the blueprint, and the plugin reads that clone as its reference while it builds against our systems.

**Priya:** Suppose sellers want help with promotions. What does adding a flow actually change?

**Tom:** It copies over the skill for that flow, connects the tools the skill calls, and writes the flow's first eval cases. Those are the three steps.

**Priya:** We have almost no tests today. I want something in CI.

**Tom:** Then we run `/author-commerce-evals`. It builds an eval suite made of a runner, initial cases that use our own catalog, and a replay gate that goes into CI.

**Priya:** And the conversion isn't all or nothing?

**Tom:** No, we pick the parts. Keep in mind that the blueprint is a reference implementation for forking, so we shouldn't treat it as a supported product.

They agreed to run the review first and decide on the promotions flow after seeing the map.